**`claude plugin list` doesn't show the plugin I'm building. Doesn't it only report installed ones?**

It reports more than that. The Claude Code shell command `claude plugin list` gives session-only plugins and skills-directory plugins (those under a skills directory such as `~/.claude/skills/`) their own sections. Each entry shows either `Status: ✔ loaded` or the load error.

To get the plugin you're developing into the output, pass `--plugin-dir`, the flag that loads a plugin for one session, with the plugin's path. The flag goes before `plugin list`:

```bash
claude --plugin-dir ./my-first-plugin plugin list
```

The output then tells you whether that plugin loaded or which error stopped it.